Riders message a bike rental company's assistant about locks, fees, and damage reports. A routing layer picks Claude Haiku 4.5 or Claude Haiku 5.5 for each turn. Unsure whether one model can use another's output, the developer wrote a step that throws away everything but the rider's latest message whenever the model changes.

That step should go. When a router or fallback moves a conversation between models, the code should keep sending the whole history in the Messages API `messages` array.

The API deals with thinking blocks, the content blocks holding reasoning, for this pair of models. Going from Claude Haiku 4.5 to Claude Haiku 5.5, the conversation's reasoning is kept. Going the other way, Claude Haiku 4.5 can't read Claude Haiku 5.5's thinking blocks, and the API drops them without an error. Neither direction calls for trimming the history by hand.